**Q: All I want is to rename a vault credential in the Claude API. Do I need to resend the token and everything else along with the new name?**

No. The beta Update a Credential endpoint, `POST /v1/vaults/{vault_id}/credentials/{credential_id}`, takes three body parameters, and each of them is optional:

- `auth` holds new authentication settings for the credential.
- `display_name` is the human-readable name, from 1 to 255 characters.
- `metadata` is a metadata patch, given as a map of keys.

For a rename, a body with just the name is enough:

```json
{ "display_name": "Example credential" }
```

Add `auth` when the authentication settings themselves need to change, and add `metadata` when you want to set or remove metadata keys.